Planning a move to Claude Sonnet 5.6, the owner of a smart-home voice hub lists what could go wrong. The hub rewrites its instructions when a different family member speaks, and its device tools come from an MCP server whose list grows whenever a gadget is paired.

Both habits change what precedes the model's `thinking` blocks. Claude Sonnet 5.6 checks that the system prompt, tools and earlier messages are unchanged when those blocks are sent back, and returns a 400 error by default if they differ. Conversations should become append-only before the switch:

1. Search the code for edits to earlier turns. If a product such as the Claude Agent SDK manages the history, there might be nothing to change.
2. Replace each edit. Instructions or tools, for example, can be changed without an edit.
3. Pin the MCP server's tool list, since it can change.

Afterward, test on Claude Sonnet 5.6 outside a batch.